**We run production traffic on the Messages API. I assumed Managed Agents workflow runs have their own separate quota. True?**

They share yours. A workflow run in Claude Managed Agents (dynamic workflows are in beta) executes an agent-written program whose agents work in session threads. Each model request from those threads counts toward your organization's Messages API rate limits for the model that the thread uses, alongside the rest of your traffic.

With as many as 64 threads working at once in a run (a number the API doesn't guarantee), that load sits on top of your production calls to the same model. Leave headroom for the run within those limits, or request higher limits.